`/fork` in Claude Code behaves differently depending on whether agent view is on. Agent view is the research preview screen, opened with `claude agents`, that manages background sessions. With it available, `/fork` copies the current conversation into a new background session with its own row. When agent view is turned off, the same command starts a forked subagent instead of copying the session.